A legal technologist is vetting a command before his firm's attorneys use it. He wants to know what happens between typing it and a file changing on disk, and whether a typo could alter a client's folder unseen.

The matter-workspace skill of the ip-legal plugin, in Anthropic's claude-for-legal repository, lays out the order for Claude. First, Claude reads the practice-level profile at `~/.claude/plugins/config/claude-for-legal/ip-legal/CLAUDE.md` and confirms that the `## Matter workspaces` section is populated. Next it dispatches on the first token of `$ARGUMENTS`, the words typed after the command: `new`, `list`, `switch`, `close` or `none`. In this call the first token is `switch`:

```
/ip-legal:matter-workspace switch acme-trademark-2026
```

The final instruction reads: "Show the user what changed and confirm before writing." An attorney is therefore meant to see the change and confirm it before the file is written.